Dara manages field crews for a solar installer and spends most days away from her desk. Her company was weighing whether its approved-query dashboards, and the ability to view a colleague's shared results, would work on her phone, and what it would need in place first.

Certified queries and live sharing in Claude Data are available on web, desktop, and mobile, so Dara's phone is covered. Two conditions apply. The company must be on a Team or Enterprise plan, and it needs a data connector, such as a warehouse or CRM. Certified queries are the official queries a data team has approved and certified for new dashboards to reuse. Live sharing lets people in the organization who open a shared dashboard see results from the sharer's connections, even if they don't have access to the data source behind it.